**Is there an API that tells me how many tokens we used and what it cost, broken down by model or workspace?**

Yes. Claude Platform's Usage and Cost Analytics API, which is in beta, has two endpoints for this. `GET /v1/organizations/analytics/usage` returns token and request counts, and `GET /v1/organizations/analytics/cost` returns spend in USD. Both live on `https://api.anthropic.com` and describe your organization's history. You can slice that history by dimensions such as `model`, `workspace_id`, `api_key_id`, `service_tier`, `product` and `actor`. For a per-model view of tokens, query `/usage` grouped by `model`. For a per-workspace view of spend, query `/cost` grouped by `workspace_id`. In the SDKs the two endpoints sit under `client.beta.organization` as `.analytics.usage` and `.analytics.cost`.